Someone who needs to build an app or run its tests will not find those actions in the Revyl plugin for Claude, even though that plugin can list an organization's latest builds and operate cloud devices. Building and testing are handled in a separate place, the command-line tool known as the Revyl CLI.